**No rejection in the response, so still under review?**

**Q:** Our customer applied straight to Anthropic for Enterprise Frontier Safeguards (EFS). I poll their profile and see no decline. Safe to conclude it's still in review?

**A:** No. The response might not show a decline, so ask the customer where their application stands. Keep retrieving the user profile on a schedule with `GET /v1/user_profiles/{id}`, shown here with the Python SDK:

```python
client = anthropic.Anthropic()

profile = client.user_profiles.retrieve(profile_id)

print(profile.programs)
```

Check three feature statuses: `storage`, `cmek` and `human_review_exemption`. All three become `active` after two things happen: Anthropic approves the customer, and the customer accepts the EFS terms in the Verification Portal. An approved customer who hasn't accepted those terms yet isn't finished.